**Our network team copied Anthropic's inbound IP ranges into the firewall for our Inference hooks server. Correct list?**

Wrong list. Inference hooks (Claude Enterprise only) calls to your AI security server, the HTTPS service that returns verdicts, originate from two blocks in Anthropic's published outbound IP ranges:

- `160.79.104.0/21`
- `153.61.216.0/21`

The inbound ranges don't cover all of those addresses, so allowlist the two blocks above instead.

A firewall rule narrows your server's exposure, but it doesn't prove a request came from Inference hooks, because those blocks carry other Anthropic egress traffic too. Keep verifying the `webhook-signature` header on each request.